**Will push notifications work from my Bedrock agent?**

*We run a TypeScript Agent SDK agent on Amazon Bedrock. I figured `PushNotification` works the same on any provider and planned to send a paragraph-long status to my phone. Any catch?*

There are two. Delivery for Claude Code's `PushNotification` tool goes through Anthropic-hosted infrastructure, and that infrastructure isn't accessible from Amazon Bedrock. The same holds for Claude Platform on AWS, Google Cloud's Agent Platform and Microsoft Foundry.

The second catch is length. Where push delivery is available, `message` should stay under 200 characters, since mobile operating systems truncate anything longer.

```typescript
type PushNotificationInput = {
  message: string;
  status?: "proactive";
};
```

The tool sends a proactive push notification to the user. `message` is required, and `status` is optional with `"proactive"` as its only value.